Reviewing a teammate's approval flow for a recruiting tool, a developer spots three shortcuts: a callback address with an extra path segment per customer, one hard-coded `state` string, and a 20-character `code_verifier`.

Each breaks a rule for the pushed authorization request (PAR) in Claude Platform OAuth, a beta service. The `redirect_uri` has to match a registered redirect URI exactly and can be up to 2,048 characters. The `state` must be random and used once, also up to 2,048 characters, and the app checks it on the callback. The PKCE `code_verifier`, which the app later sends when exchanging the code, needs 43 to 128 characters. The PAR request carries the challenge derived from it:

```text
code_challenge = BASE64URL(SHA256(code_verifier))
code_challenge_method = S256
```

The encoded challenge is sent without padding.